Two colleagues at a fintech startup need the same data. Hana wants to look up the organization's automation identities from her laptop this afternoon, and Tom wants a pipeline job to pull that list every night. Both know the call needs a special token and neither knows where it comes from.

The Claude API's List Service Accounts endpoint, `GET /v1/organizations/service_accounts`, requires an OAuth access token with the `org:admin` scope. There are two ways to obtain one. The first is a login command:

```bash
ant auth login --scope org:admin
```

The second is a workload identity federation (WIF) rule. Hana can run the command in her terminal, while Tom can look at a WIF rule for his job. An Admin API key is not an alternative for either of them, since this endpoint does not accept one.